Context editing breaks the Claude API prompt cache on every pass, which puts it on the checklist for a mid-task cache-breaker audit. A cache-breaker is a change that stops a request from reusing its cached prefix. The same audit should look for dynamic content placed above a cache breakpoint, a structured-output format that gets set or changed, a switch of `speed`, and a task budget that is changed while the task is running.